A message to a customer about an outage can be built around four points: what went wrong, explained clearly and without technical language; how it affects that customer specifically; where the work stands (investigating, identified, fixing or resolved); and when resolution is expected, given as a specific time if known or otherwise as a promise to update every X hours. Those points are the labels What happened, Impact, Status and ETA for resolution in the outage template of `/draft-response`, a skill in the customer-support plugin of Anthropic's knowledge-work-plugins repository.